**Three document types for Claude API citations. When would I pick custom content over the other two?**

Choose it for lists, transcripts, text with special formatting, or any case where you need more granular citations. The deciding factor is how the document gets divided into citable chunks. Plain text documents suit ordinary prose, and the API splits them into sentences automatically. PDF documents get the same sentence treatment once their text is extracted, though a scanned PDF with no extractable text can't be cited at all. Custom content is the one type that receives no additional chunking: the text blocks you send are the chunks. A bulleted checklist or a speaker-by-speaker interview fits it well, and its citations come back as block indices.